Helm, Argo CD, and `kubectl apply` each finish removing an old Claude Enterprise MCP tunnel install marked "This is a beta tunnel" in their own way, after the pods are gone. Helm chains the uninstall to the pod wait with `&&`:

```bash
kubectl -n mcp-tunnel wait --for=delete pod --timeout=330s \
  -l app.kubernetes.io/instance=mcp-tunnel,app.kubernetes.io/component=gateway &&
  helm uninstall mcp-tunnel -n mcp-tunnel
```

The other two tools omit `helm uninstall` and the `&&` before it. With Argo CD, delete the install's Application. With `kubectl apply`, delete from the cluster the resources in that install's manifests.